Validity and Signature appear in both sets of certificate requirements for MCP tunnels in Claude Enterprise. Your own certificate authority (CA) certificate must be within its validity period and signed with SHA-256 or stronger, and the same two rules bind any server certificate that you issue. The **Your own CA** certificate option tightens validity for the CA: more than 90 days must remain.